# Troubleshooting Code sessions after Claude Desktop v6.28899.2

These entries cover behavior that Claude Desktop v6.28899.2 (2026-11-19) changed, mostly in the Code tab.

**SSH setup won't connect to a host.** Look at `ssh.log` on your own computer, which shows the output that came back in place of the line setup expected. This release stopped setup from connecting when something on a Linux, macOS or Git Bash host removed or changed the first line that setup's first command prints. The causes named were a login wrapper, `ForceCommand` and a startup file. A banner printed before the line was not a cause.

**Another account can't open a file that Claude wrote.** Files Claude created over SSH or in WSL began to follow a stricter login-shell umask, the setting that limits the permissions of new files. As a result, other accounts might be unable to read them.

**An SSH session opened in Plan or Manual, though it was saved in a different mode.** If a session saved in Auto, Accept edits or Bypass permissions had moved to Plan or Manual while the app was closed, it stayed in Plan or Manual at launch.

**A saved environment variable has no effect.** Code sessions started without the variables that can change how Claude Code loads. The environment editor named any such variable that you had saved and said where to move it.

**The Claude Code download failed.** A restart was no longer the way to trigger another attempt: the app retried by itself within minutes.